**Fine-grained tool streaming and text editing support in anthropic-sdk-java**

Fine-grained tool streaming arrived in Anthropic's Java SDK on 2025-06-11 under the identifier `fine-grained-tool-streaming-2025-05-14`. That release, 2.1.0, also supported a new text editor tool, `text_editor_20250429`. Java developers who wanted the newer text editor had to wait until 2025-08-05, when version 2.3.0 added `text_editor_20250728`.